A tabletop-game narrator built on the Claude API holds long conversations. Its developer has found two promising speedups, and one of them uses a message thread to stop re-sending the conversation. He then learns that the other is something a message thread excludes, yet his test script switches every winner on at once.

A measured latency search, which weighs many changes on an eval, tests **combinations**: sets of changes switched on together. Changes that can't run together go in alternative combinations and never in the same one.

He should check what a message thread excludes, then build one combination with the thread and a separate one with the excluded change. Each runs on every model, effort and thinking configuration carried forward, and the results share one table, where the two alternatives can be compared.